A GitHub repository mounted on a session is a supported place for Managed Agents on Claude Platform to load Agent Skills from. Skills are reusable, filesystem-based resources that give Claude workflows, context and best practices for a domain. Loading from the mounted repository is one of two options in Managed Agents. The other is to attach the skills in the agent's `skills` array.